The Claude Console can create, update and archive workspaces for Claude Platform on AWS, provided the user has the Admin role there. It is not the only place for these tasks: the AWS Console offers the same three operations, and so does the Admin API. Opening the Claude Console at all requires the IAM action `aws-external-anthropic:AssumeConsole`, which `AnthropicFullAccess` allows and `AnthropicLimitedAccess` allows only under a condition.